**Q: My chat app rewrites old messages before resending the history, and it passes Claude's earlier thinking blocks back too. That was fine on Claude Haiku 4.5. Still safe on Haiku 5.5?**

It isn't. Claude Haiku 5.5 has what is called preserved thinking. A thinking block holds the model's reasoning from a turn, and replaying it means sending it back in a later request as part of the history. On Haiku 5.5, editing earlier turns of the conversation invalidates those replayed thinking blocks.

This is a breaking change for code written for Claude Haiku 4.5, and your rewrite step is exactly the pattern it affects. If you replay thinking blocks to Haiku 5.5 and need them to stay valid, leave the earlier turns unedited when you resend the conversation.